**Q: Two Zoom Contact Center bugs on my desk. One app gets no engagement data, and in another the channel UI never opens. Where do I look first?**

Both symptoms appear in the fast decision tree of the Contact Center runbook, which ships with the partner-built Zoom plugin in Anthropic's knowledge-work-plugins repository.

For a Contact Center app with no engagement data, the runbook points to two suspects: missing capabilities in the SDK `config`, or the wrong runtime context.

For a channel UI that does not open, it points to three: an invalid `entryId` or `apiKey` (the credentials that Contact Center channels and scenarios require), missing initialization, or a wrong mapping between service and channel.